Up to seven days can pass after an administrator disables SFTP on a host, or after SFTP stops working, while a Windows user still has previews, attachments, downloads, the Changes pane, and copied plugins in an SSH remote session. A connection left open can keep them even longer. The reason is that some connections from Windows devices don't rely on the host's SFTP service for these features, a behavior of Claude Desktop 4.23118.0 and later versions.